Meeting notes, a report, a photo of a whiteboard or an idea just talked through with Claude can all become finished work without leaving the chat. Claude uses what is already in the conversation, the files the user attaches, their skills and the tools they have connected, including a drive, calendar or team chat. A request like "Make a six-slide Claude Slides deck from this report for my leadership team" turns that material into an artifact, which opens in a panel beside the conversation.